**Q: Heartbeats, acks, stop calls... do the work-item endpoints for a self-hosted worker on Claude Platform on AWS each need their own permission?**

One AWS IAM action, `aws-external-anthropic:ProcessEnvironmentWork`, authorizes all five routes:

```text
GET  /v1/environments/{id}/work/poll
POST /v1/environments/{id}/work/{work_id}
POST /v1/environments/{id}/work/{work_id}/ack
POST /v1/environments/{id}/work/{work_id}/heartbeat
POST /v1/environments/{id}/work/{work_id}/stop
```

These let a self-hosted sandbox worker poll for environment work items, post results, acknowledge, heartbeat and stop them. Grant the action only to principals that run such workers. When blocking it, note that the `Create*`, `Update*`, `Delete*` and `Archive*` wildcards all miss it, so a deny has to name `ProcessEnvironmentWork` itself.